# How to check integrations for the Product Counsel plugin

The Product Counsel plugin (`product-legal`) in Anthropic's `claude-for-legal` GitHub repository handles product legal workflows such as launch review, marketing claims review and feature risk assessment. Some of its features can draw on outside systems, and these steps show how to learn which ones are reachable.

**1. Know which integrations are involved.** Five kinds of external integration are referenced by some features: document management, launch trackers, eDiscovery, case management and regulatory feeds. These integrations are not bundled with the plugin.

**2. Run the check.** The plugin's setup command, the cold-start interview, accepts a flag that reports what is available in your environment:

```
/product-legal:cold-start-interview --check-integrations
```

**3. Read the result by category.** The plugin reaches an external system through an MCP server, a connector that exposes that system to Claude over the Model Context Protocol. If your environment has an MCP server for one of the five categories, the features that reference it will use that server.

**4. Plan for any gaps.** A missing server does not stop the work. The plugin falls back to file upload and manual workflows, so you supply the material yourself.

Launch trackers show what a connection adds. With a tracker connected, the cold-start interview pulls launch history, the `launch-review` skill pulls ticket context, and the scheduled `launch-watcher` agent monitors the calendar.

Whichever route supplies the material, every output of the plugin is a draft for attorney review and not a legal conclusion.